Four outcomes are possible for a request sent through the Claude API's Message Batches API: `"succeeded"`, `"errored"`, `"canceled"` and `"expired"`. Python code finds the outcome at `result.result.type` and ties it to the original request through `result.custom_id`, the label assigned at submission. The `result` objects come from looping over `client.messages.batches.results` with the ID of a batch created earlier.

```python
import anthropic

client = anthropic.Anthropic()

for result in client.messages.batches.results(message_batch.id):
    if result.result.type == "canceled":
        print(f"[{result.custom_id}] Canceled")
```